**Q: My teammate and I each wrote a version of our Claude prompt, and we've been arguing about whose is better. Is there a way to settle it?**

Compare evaluation scores. In the prompt evaluation workflow from the Claude Academy course "Claude with Google Cloud's Vertex AI", a prompt is run through Claude on a dataset of sample inputs, a grader scores each response (typically from 1 to 10), and the scores are averaged. Do that for both versions, and the higher average shows which one performs better. In the course's example, prompt v1 scored 7.66 and prompt v2 scored 8.7, so v2 performed better. From there you can use the better-performing version or keep iterating to reach higher scores.